**Q: I'm our Google Cloud admin, and I've been asked to give people access to Claude Code through Claude Models on Google Cloud (Anthropic managed). Which permission do I grant, and does our CI's service account need it as well?**

Grant the `roles/claude.user` IAM role on the Google Cloud project that you use for Claude Models on Google Cloud (Anthropic managed), the Claude API that Anthropic runs and you reach through that project.

The requirement applies to every identity that runs Claude Code. Each developer's Google account needs the role, and so does any service account that runs Claude Code, including the one your CI job uses. A reply to a test prompt confirms that the role and credentials work.